**Q: Which agent makes the charts in the Multi-Agent Research System, what tools does it get, and where do the images end up?**

Charts are the job of the Data Analyst subagent in the `research-agent` demo from `anthropics/claude-agent-sdk-demos`. It extracts metrics and generates charts, and it has four tools: `Glob`, `Read`, `Bash` and `Write`. Its output goes to two folders. PNG visualizations are saved in `files/charts/`, and data summaries are saved in `files/data/`. The Lead Agent, which coordinates the run, spawns the Data Analyst after the web research stage and before the Report Writer. `WebSearch` is not among the Data Analyst's tools, since gathering information from the web is the role of the Researcher subagents.